An engineering lead maintaining an existing reporting job for a Claude Console organization may need token totals per model, per workspace or per service tier. The job may also need input separated into uncached and cached, alongside cache creation tokens, output tokens and usage of server-side tools like web search. All of this comes from one endpoint, `/v1/organizations/usage_report/messages`, known as the Usage API. It is a legacy endpoint, part of Claude Platform's Usage and Cost API, and needs Admin API credentials.